Hana is evaluating a customer-ticket triage agent and wants to run the same batch of tickets twice, each time on a different model, to compare the results. She assumed she would need to reinstall or reconfigure something between the runs.

Her agent is built on the Claude Agent SDK, the Python and TypeScript package that embeds Claude Code's agent loop in an application. There, the `model` option chooses which model runs the session. She starts one session with `model` set to the first candidate and another session with it set to the second, leaving the prompt and tools unchanged.

If her agent also sets `effort`, the option that controls how much reasoning Claude applies, she should check each candidate, since not all models support the effort parameter.